**Worked example: importing an existing Anthropic service account into Terraform**

Suppose an Anthropic organization already has a service account, meaning a named non-human identity within that organization, and a team wants Terraform to manage it. The Anthropic Terraform provider (`anthropics/anthropic`, in public beta) covers this object with its `anthropic_service_account` resource, and that resource supports import.

The team starts with a resource block. A name is all that a minimal configuration needs. The block below is the one from the provider's documentation, where `ci-deploy-bot` is only a sample value:

```terraform
resource "anthropic_service_account" "example_service_account" {
  name = "ci-deploy-bot"
}
```

Next comes the import, which identifies the account by its ID. The placeholder in quotes is replaced with the service account's ID:

```shell
terraform import anthropic_service_account.example_service_account '<service_account_id>'
```

Beyond `name`, the block can carry three optional arguments: `deletion_protection`, `organization_role` and `description`. The last of these is a String of free text, which the team could use for a short note about the account.

Seven further attributes are read-only:

- `id` is the tagged ID of the service account.
- `created_at` tells when it was created, and `updated_at` tells when it was last updated.
- `archived_at`, if set, means that the service account is archived.
- `created_by_actor_id`, `updated_by_actor_id` and `archived_by_actor_id` identify the actors behind the creation, the last update and the archiving.